Thomson Reuters, Zapier and Jamf are among the customers running Claude Cowork in production whose experience supplies examples for an Anthropic deployment guide. Further examples come from four of Anthropic's internal teams: finance, legal, sales and product. Anthropic writes, "While the use cases are specific to Anthropic and other enterprises, the best practices and patterns are not." The statement appears in the foreword to "Deploying Claude across your organization."